**Is it fine to decide how we'll compute cost after the Claude eval runs finish? The token counts won't change.**

The counts stay fixed, but the reported cost doesn't. One run can show costs that diverge severalfold depending on the pricing basis. Cached input bills below fresh input, so a cache-adjusted accounting and a flat accounting (which ignores the cache discount) of the same run separate fast when cache rates are high.

Lock the basis and state it before the search starts. It has three parts:

- which price sheet you use
- whether costs are cache-adjusted
- promo or standard pricing

The cost-margin gate, which requires a candidate to be strictly cheaper by a registered margin, is measured at that stated basis. For cache-adjusted figures, note that the cache-read price differs by model.